**Decision guide: what to report after `again.md`**

In the pull request review crew, a quickstart from the GitHub repository anthropics/claude-quickstarts in which Claude agents review pull requests, the file `pr-review-crew/prompts/again.md` sends the reviewing agent over its review one more time before it finishes. A finding here means a problem that the agent reports about the pull request. The cases below follow the prompt's rules on where to look and what to return.

**A changed function or branch already has one fault recorded.** The agent returns to it. The prompt's words are "where you found one fault, look there for a second, different one."

**The second look turns up the same fault again.** The agent leaves it out. The prompt allows only findings that are not in the agent's earlier answers, so a fault that was already reported does not belong in this reply.

**The second look turns up a different fault that was never reported.** The agent reports it. It meets both conditions, since it differs from the first fault and is absent from the earlier answers.

**The extra pass finds nothing new anywhere.** The agent returns an empty list. The prompt says so directly: "An empty list is right if there are none."

Taken together, the reply to `again.md` holds only additions to the review. It may contain one new finding, several, or none, and the prompt counts none as a correct answer when nothing new exists.